**Passing MCP tool definitions to the Messages API in Rust**

Model Context Protocol (MCP) and Anthropic's Messages API carry the same information about a tool, but in Rust they hold it in different types. A client that wants Claude to see an MCP server's tools therefore maps three fields across: name, description and input schema. When a tool has no description, the field is left out. The Rust client in the MCP "Build an MCP client" tutorial performs this mapping into `ToolDefinition` values, ready for the `tools` parameter, with the expression below, which forms the body of `convert_tools`.

```rust
tools
    .iter()
    .map(|tool| ToolDefinition {
        name: tool.name.to_string(),
        description: tool.description.as_deref().map(str::to_string),
        input_schema: Value::Object(tool.input_schema.as_ref().clone()),
    })
    .collect()
```